**Seeing which Connectors an organization has, newest first**

To see the Connectors of an organization on the Claude Platform, with the latest addition at the top and earlier additions following it, a developer uses the beta Organization API. The request is a GET to the collection path for connectors:

```
GET /v1/organizations/connectors
```

In the Claude Platform API reference, this operation is named List Connectors. Its ordering places the most recently added Connector first in the results.